A Terraform configuration that needs a skill's identifier, label, origin, newest version or timestamps can read them from six attributes that it cannot set. The identifier is `id`, the label is `display_name`, the origin is `source`, and the newest Skill Version's ID is `latest_version_id`. Timestamps come from `created_at` and `updated_at`. Together these make up the read-only schema of `anthropic_skill`, a data source in Anthropic's beta provider `anthropics/anthropic`.

```hcl
output "newest_version" {
  value = data.anthropic_skill.example.latest_version_id
}
```